To place a neighbouring row's value beside the current one, look back with `LAG(value, 1) OVER (PARTITION BY entity ORDER BY date_col)` or look ahead with `LEAD(value, 1)` over that identical window. Finding a user's first or last status uses `FIRST_VALUE(status)` or `LAST_VALUE(status)`, partitioned by `user_id`, ordered by `created_at`, and given the frame `ROWS BETWEEN UNBOUNDED PRECEDING AND UNBOUNDED FOLLOWING`, which spans the whole partition. Anthropic's knowledge-work-plugins GitHub repository shows all four in the data plugin's `sql-queries` skill.